**Q: Which unit tests does single-agent-loop-kit expect for a tool that wraps a subagent?**

Two always, and sometimes a third. Step 4 of the skill in Anthropic's single-agent-loop-kit tests two failure paths directly, with no model in the loop, and keeps both as unit tests:

1. A call with a required field missing is refused.
2. A result that does not fit the response schema comes back flagged.

The third applies only if the wrapper tool took on a hard limit, such as a required approval or a cap on what the subagent may change. Then call the tool directly with a case that must be refused, and keep that as a unit test too. Usually no rule moves in this step, because the subagent keeps its prompt and its tools.